A teacher who needs a lesson plan that is ready for the classroom and aligned to standards has a dedicated agent skill for the job in Claude for Teachers. The same skill can optionally match the plan to the curriculum that the teacher uses. In the GitHub repository anthropics/k12-teacher-skills, this skill is named `k12-lesson-plan-creation`.